To check whether a chart still reads for colorblind viewers, one can test it with a colorblind simulator. That testing step appears among the accessibility considerations in the data-visualization skill, part of the Data Analyst plugin that Anthropic publishes in the anthropics/knowledge-work-plugins repository. As example simulators for the job, it lists Coblis and Sim Daltonism.